# Troubleshooting: IdP requests through a proxy on the Claude apps gateway

These entries cover connecting to the identity provider (IdP) by hostname, a Claude apps gateway mode available in v2.1.331 or later. It is meant for a forward proxy that refuses `CONNECT` to IP addresses when you also need `NO_PROXY` entries and therefore cannot use proxy-only egress.

**The proxy rejects `CONNECT` to the IdP's IP address.** The mode needs two settings, one in `gateway.yaml` and one in the gateway's environment next to the proxy variables:

```yaml
oidc:
  use_proxy: true
```

```bash
export CLAUDE_GATEWAY_IDP_CONNECT_BY_HOSTNAME=1
```

Also confirm that no host from the IdP's discovery document appears in `NO_PROXY` or `no_proxy`.

**A request fails with `ECONNREFUSED_SSRF`.** An IdP URL that goes through the proxy uses `http://`. Every proxied IdP URL must use `https`.

**Amazon Cognito is the IdP and `NO_PROXY` contains `.amazonaws.com`.** That suffix matches Cognito as well. Rewrite the AWS entries in both `NO_PROXY` and `no_proxy` as full hostnames.

**Sign-in works, but the proxy blocks Anthropic inference or telemetry.** The variable changes IdP traffic only. The gateway keeps using IP addresses for `provider: anthropic` upstreams, their Workload Identity Federation token exchange, and `telemetry.forward_to`. Permit `CONNECT` to those hosts' IP addresses in the proxy.

**Check before closing the ticket.** With the variable set, the gateway no longer verifies the address behind a proxied IdP hostname. Allow the IdP's hosts in the proxy, and make it refuse any name that resolves to a loopback, unspecified (`0.0.0.0`), link-local, or cloud metadata address.